`additionalDirectories` or `add_dirs` is the Claude Agent SDK option for passing extra directories, and the SDK hands them to Claude Code as `--add-dir`. When the `"project"` setting source is active (through `settingSources` in TypeScript or `setting_sources` in Python), each directory passed this way contributes its `.claude/skills/`, `.claude/commands/`, and `.claude/agents/` folders. Those skills, commands, and subagents load in addition to the ones found from the working directory.